Kenji, a data scientist, uses Claude through his employer's Team plan on his work address. He also has an older account on Gmail that he wants to shut down. He has searched his work settings for a way to close it and can't find one that applies.

The Close your personal account setting, found in an organization account under Settings > Account, is for a personal Claude account on the same email address as a Team or Enterprise organization. Kenji's Gmail account is on a different address, so that route doesn't cover it.

He should log in to the personal account itself and follow the Delete your Claude account process. The same applies to anyone who isn't in a Team or Enterprise organization at all and wants to close a personal account.